**Why a reworded or shorter answer could still pass a RAG evaluation**

An answer about the Prompt Generator tool left out the reference answer's context on the Claude iOS app and the Claude Team plan, yet it was marked correct, because those points were judged supplementary. Other answers passed despite different phrasing or added elaboration. Two tests decided each case: the critical information had to be kept, and nothing could contradict the reference. This substance-over-wording grading came from Claude 3.5 Sonnet, acting as judge in the recorded end-to-end evaluation of the Claude Cookbook's retrieval augmented generation (RAG) guide, published July 2, 2024.